**Decision guide: managing Claude Tag Bundles through the API or in claude.ai**

A Claude Tag Bundle collects connectors, Plugins, repositories, credentials, and domains under one name, as access that Claude can use in a Slack channel or a Slack workspace. The questions below show whether the Claude Tag API fits the job.

**Which operation do you need?**

| Operation | Claude Tag API | claude.ai |
|---|---|---|
| Create a Bundle | Yes | Yes |
| Edit a Bundle | Yes | Yes |
| Change its connectors | No | Yes |
| Delete it | No | Yes |

A script can create and edit Bundles, while connector changes and deletions have to be done in claude.ai.

**Does the organization use customer-managed encryption keys?** The beta Create Bundle request is not supported there. It returns HTTP 400 `cmek_operation_unsupported` when the organization uses such keys, and HTTP 400 `cmek_not_ruled_out` when it may use them.

**Do the organization's settings permit the request?** Three conditions each produce HTTP 403. If changes through the Claude Tag API are not enabled, the code is `claude_tag_writes_not_enabled`. If remote sessions are not enabled, it is `remote_sessions_not_enabled`. If the compliance configuration does not let Claude Tag store anything new, it is `compliance_configuration_restricted`.

**How many Bundles exist already?** With 400 or more in the organization, Create Bundle fails with HTTP 400 `bundle_limit_exceeded`. An automated process that creates many Bundles cannot remove them through the API, because deletion is available only in claude.ai.